**Before and after: editing one paragraph of a Claude API cost report**

The draft, written while Anthropic's Cost Optimization page was unreachable, read:

> Rates are the usual ones for this model. Caching should save the percentage we normally see.

An editor would raise four objections.

First, the draft names no page. A Claude API cost audit depends on two current Anthropic pages: Pricing, which gives per-model rates and multipliers, and Cost Optimization, which gives measured expectations and the starting-model recommendation. Both are consulted before a dollar amount, multiplier or published figure is written into a report or into code.

Second, "the usual ones" means remembered rates, which rank last for every model. The live Pricing page comes first. Realized rates derived from the Usage and Cost Analytics API reports come next, and current rates from the account's owner come after those. A recalled number may appear only when none of these is available and the owner still wants one, and then it is marked "unverified - from memory" at every appearance.

Third, the caching claim leans on a recalled measurement. With the Cost Optimization page out of reach, expected effects are given as relative buckets without figures.

Fourth, the reader cannot tell what was fetched. The report should log each page with the time of the fetch, cite the page next to every figure drawn from it, and say plainly when a fetch failed.

The revision:

> Pricing page: fetched [date and time]. Cost Optimization page: fetch failed at [date and time]. Input rate: [value] (Pricing page). Expected effect of prompt caching: large. Expected effect of output trimming: small. These effects are relative buckets because no current measurements were available.